**Which exception the room-booking tool catches when nothing comes back**

To list free meeting rooms, the `find_available_rooms` tool in Claude Academy's example MCP server (MCP Python SDK version 2) has to reach the booking API. It does so through a connection object called `api`, and that connection comes from a library called `httpx2`:

```python
rooms = await api.get("/rooms")
```

Sometimes the request goes out and the booking API sends nothing back. The tool handles that situation by placing the call in a `try` block and catching the library's exception, after which it raises a `ToolError` with a message for Claude. The exception it names is this one:

```python
except httpx2.RequestError:
```